Conversations in a sales-CRM copilot on Claude Fable 5.1 survive until the page is reloaded. On reload, the backend rebuilds each message from its own dataclasses, and earlier reasoning stops carrying over.

A round trip through ORM objects, dataclasses or a "normalize" pass is where history drifts: interior whitespace changes, numbers are formatted differently, keys are coerced, and content flips between string and block shapes. Preserved thinking on the Claude API recomputes a record of the conversation before each `thinking` block and requires a match, tolerating only a limited, listed set of differences.

The copilot should store wire bytes. It persists the `messages` array exactly as sent and the assistant content exactly as received, including `tool_use.input` as produced and text blocks untrimmed. Later requests echo those stored bytes and never rebuild history from the domain model.